# How position changes meaning in a Claude Messages API request

In the Claude Messages API, where a piece of text sits in the request determines what it does. Two cases show this: system instructions and `assistant` messages.

**System instructions.** Their place follows from the moment they should take effect. A rule meant to govern the conversation from its first turn belongs in the top-level `system` field, which the Ruby SDK spells `system_` and the C# and Go SDKs spell `System`. A rule that should begin later goes inside `messages`, as an entry with `"role": "system"` directly after a user turn. Only supported models take such an entry, and it must stay where it was put in later requests. It carries as much authority as the top-level field, and inserting it leaves the prompt cache valid for everything ahead of it.

**Assistant messages.** Developers may write `assistant` messages themselves. In the middle of `messages`, such a message is ordinary history. In the final slot, it becomes a *prefill*: text that Claude continues, used to fix how the reply opens, for example in a set format or with no preamble. The response contains just the continuation, so an application that wants the complete text concatenates its prefill with the returned `text`.

That final slot is not open on every model. Claude 4.5 and earlier models accept a prefill, provided the model isn't retired on the platform being called, since every request to a retired model fails. Every other model answers a prefill with a 400 error, and the application has to end `messages` with a `user` message and use an alternative, such as structured outputs or a system prompt instruction. The model decides this, and the API version plays no part.